Setting up a TypeScript file in which Claude streams a reply and calls Zod-typed tools requires a client, a tool helper and a schema library. They arrive as the default export `Anthropic`, the named export `betaZodTool` and the named export `z`. Once `new Anthropic()` has created the client, the runner is found under the beta namespace, at `client.beta.messages.toolRunner`.

```typescript
import Anthropic from "@anthropic-ai/sdk";
import { betaZodTool } from "@anthropic-ai/sdk/helpers/beta/zod";
import { z } from "zod";

const client = new Anthropic();

const getWeather = betaZodTool({
  name: "get_weather",
  description: "Get current weather for a location",
  inputSchema: z.object({ location: z.string() }),
  run: async ({ location }) => `72°F and sunny in ${location}`,
});

const runner = client.beta.messages.toolRunner({
  model: "claude-opus-5-6",
  max_tokens: 64000,
  tools: [getWeather],
  messages: [{ role: "user", content: "What's the weather in Paris and London?" }],
  stream: true,
});
```